**Q: We have several organizations under one parent. I thought a key made in claude.ai could cover all of them, and one of our older keys does. What applies now?**

An Enterprise Admin API key that you create in claude.ai works for your own organization only. A new key that spans all organizations under a parent organization has two requirements: the parent must be enrolled in Centralized Management, and it must include a Claude Enterprise organization. If either condition isn't met, create one key in each organization.

Your older key is unaffected. Existing keys from claude.ai or the Claude Console that already work across all organizations retain that access.